**Q: I already capture raw camera video with the Zoom Meeting SDK on Windows. My guess is that screen share reuses the same renderer setup with a different type constant. Is that right?**

Yes. The partner-built Zoom plugin in Anthropic's knowledge-work-plugins repository explains that raw screen share capture in the Zoom Meeting SDK for Windows follows the same pattern as raw video capture. You use an `IZoomSDKRenderer`, the object that holds the subscription, and your own implementation of `IZoomSDKRendererDelegate`, the object that receives the frames. The difference is the data type that you subscribe to: `RAW_DATA_TYPE_SHARE` instead of `RAW_DATA_TYPE_VIDEO`. The renderer call has the form `subscribe(userId, RAW_DATA_TYPE_SHARE)`.